Jun works only on the API and wants to be sure that the frontend team's instructions about components never reach his sessions. He is about to write a list of files for Claude to ignore.

Whether he needs it depends on where he launches Claude Code. A session started from `packages/api/` loads the root CLAUDE.md and `packages/api/CLAUDE.md`, and skips sibling files such as `packages/web/CLAUDE.md`. Those siblings are already out of scope, so `claudeMdExcludes`, the setting that excludes CLAUDE.md files for packages a developer never works in, is not needed in the package's settings.

The setting becomes useful if Jun also starts sessions from the repository root. In that case he adds `claudeMdExcludes` to the root's `.claude/settings.local.json` instead of to `packages/api/.claude/settings.json`.